**A contractor asks for bucket access**

A freelancer hired to tidy cloud costs for a wedding-speech drafting app requests read access to every bucket. The lead developer checks what one of them holds before approving.

That bucket receives Transcripts from Enterprise Frontier Safeguards (EFS, in beta). Anthropic writes Transcripts in a form the customer's team can read, so they show prompts and responses in the clear. They might also include requests that never lead to a Safety Case, the record of identifiers and details such as status and policy categories. Ordinary speech drafts could therefore be there too. Customers should plan who can read this bucket, which makes the freelancer's request a deliberate decision. On Anthropic's side the limit is fixed: its identities can't read the Transcripts in the bucket, on Amazon S3 or on Google Cloud Storage.